**Design note: what the Field monitor agent's instructions ask for in Claude Managed Agents**

Field monitor, a Claude Managed Agents quickstart, produces a weekly what-changed brief on a topic from software blogs. Its work is split between standing instructions in the agent definition, `agent.md`, and a short task message in the scheduled deployment, `deployment-weekly-field-digest.yaml`.

The standing instructions expect a topic and a lookback window, which defaults to 7 days. They lay out five steps:

1. Search arXiv, Hacker News, lobste.rs and high-signal blogs for posts inside the window that match the topic.
2. Group the posts by theme instead of by where they were published. A cluster is named for its claim or shift, such as "inference-time scaling beats more params for reasoning".
3. Give every cluster a one-paragraph synthesis, its 2-3 strongest sources, and a "so what" line stating whether builders should work differently today or the result is lab-only.
4. List separately the people whose posts drove the most discussion during the window.
5. Write a dated digest page to Notion, in the team's field-watch database.

A closing paragraph sets the bar for inclusion. A paper restating a known result on a new benchmark counts as noise, while a post about shipping something in production and what broke counts as signal.

The deployment's task message is one sentence, delivered as a `user.message` event:

```yaml
initial_events:
  - type: user.message
    content:
      - type: text
        text: |-
          Run your scan for the past 7 days and write this week's digest.
```

Its 7 days match the default window in the instructions, and the method of building the digest is left to `agent.md`.